Prompts and end-of-response logic both get a review when an application jumps from Claude Opus 4.1 or an older Opus model to `claude-fable-5-2`. For the prompts, the yardstick is Anthropic's prompting best practices. For the logic that checks why a Messages API response stopped, Claude Fable 5.2 code needs branches for two more values. Those stop reasons are `refusal` and `model_context_window_exceeded`.